**Chat, Claude Code and Cowork compared**

In the webinar "The Future of AI at Work: Introducing Cowork", Anthropic describes a Chat → Code → Cowork evolution. The three stages differ in what Anthropic says each one changed.

| Stage | What Anthropic says about it |
|---|---|
| Chat | It changed how people get answers. |
| Claude Code | It transformed how developers build software. |
| Cowork | It brings that same execution power to everyone. |

Two contrasts appear in this sequence. The first is between answering and doing. Chat is described in terms of answers, while Claude Code and Cowork are linked by execution. This matches how the webinar frames agentic AI, namely as "the difference between asking questions and getting work done". Anthropic's picture of the future of AI at work follows the same line: Claude doesn't just respond to questions but does the work alongside the person using it.

The second contrast is about audience. Claude Code is tied to developers and the building of software, whereas Cowork is presented as being for everyone. The workflows named for the webinar's live demos are research synthesis, document creation and data extraction, and Anthropic describes the demos as covering multi-step workflows. Beyond the demos, the webinar addresses adoption directly, with practical guidance on rolling out Cowork aimed at admins and teams.